Complete, Tested and Secure are the first three Quality Standards in the best practices summary of `marketplace-considerations.md`, part of the plugin-dev plugin's command-development skill. For a Claude Code slash command meant for marketplace distribution, complete means fully documented with all features working. Tested means that it works in real environments and that edge cases are handled. Secure means no vulnerabilities and safe operations.